The chief technology officer of a freight company has a handful of engineers who are clearly her best, and she wants them to go well beyond casual use of AI and learn to build serious systems with it. She wonders whether Anthropic trains people like them directly.

Anthropic runs Claude Frontier Academy for this purpose. It is a program where organizations nominate their strongest people to build deep, hands-on skills with Claude. Anthropic's reasoning is that organizations are putting AI to work to speed up how they operate and to create new products and services, and that success depends on people with the skills to make that happen. Entry is by nomination only, so her company would put its engineers forward. The Academy starts with enterprise customers and partners, and its first program is the Frontier Deployed Engineer Residency.